A travel-planning chatbot keeps long chats manageable with home-made tricks: it shortens old messages on the client, and it rebuilds the system prompt each turn to include today's date. After a move from Claude Opus 5 to `claude-fable-5-2`, conversations start failing with 400 errors a few turns in.

On Claude Fable 5.2, changing earlier content invalidates the `thinking` blocks that follow it. Editing earlier messages, rebuilding `system` or `tools`, and compacting on the client between requests all count. A later Messages API request that sends back one of those invalid blocks gets a 400 error, which is the default behavior (`"error"`).

Setting `prefix_mismatch_behavior` to `"drop_block"` makes the API drop the block instead. That works as a stopgap, though dropping blocks can raise output tokens. The lasting fix is an append-only history: freeze `system` and `tools` at session start and trim context on the server.